The English language arts reference of Anthropic's `k12-lesson-differentiation` skill takes a position on the hardest part of a standard. It holds that the most demanding element "is exactly what below-level students most need to encounter with supports — not the element to remove." Its examples of such an element are identifying an author's argument and writing a claim with evidence. The statement is part of rule R2, which keeps the original standard in every tier of a differentiated lesson.